**`createStream()` and timeouts in the Claude API PHP SDK**

`createStream()` is the streaming call of the Claude API PHP SDK, and on it the timeout limits only the wait for the response to start. A stall in the middle of the stream is outside that limit. Covering it takes a second setting, `'read_timeout'`, on the Guzzle client. The error raised by a mid-stream stall comes from the HTTP client, not from the SDK. A per-request `requestOptions:` array with both limits looks like this:

```php
$requestOptions = [
    'streamingTransporter' => new GuzzleHttp\Client([
        'timeout' => 5.0,
        'stream' => true,
        'read_timeout' => 10.0,
    ]),
];
```